An app that wants a user's Claude account linked again after the link ended has one path in Sign in with Claude (beta): the user signs in and approves offline access, which allows the app to retain access, and a new sign-in connection is made. The previous connection doesn't come back, because the action that ended it, an unlink, is irreversible.